A city parking operator installed the tunnel for its garage-occupancy assistant with Helm, under the release name `parking`. An engineer goes looking for a secret called `mcp-tunnel`, having read that name somewhere as the default, and finds nothing.

Two different names are in play for MCP tunnels on Claude Platform (research preview). The setup component's `--output` flag chooses where `setup init` and `setup renew-cert` write their results. When the component auto-detects that it is running in a Kubernetes pod and the flag is absent, the value defaults to `k8s-secret:mcp-tunnel`. The Helm chart does not lean on that default: it passes `k8s-secret:<release>` explicitly.

For this release the chart therefore passes:

```bash
--output k8s-secret:parking
```

The secret to inspect is `parking`. Outside a Kubernetes pod there is no default, and `--output` is required.